A cardiologist has agreed to lead a trial at his hospital. Reading the draft protocol, he wants to know how fast he must tell the company if a patient suffers serious harm, and what else falls to him.

He is the Principal Investigator (PI). The clinical-trial-protocol skill in Anthropic's anthropics/healthcare repository, in its guidance for protocol Section 10.5, has the PI report serious adverse events (SAEs) to the sponsor within 24 hours and to the institutional review board (IRB) per its timeline. The PI also conducts the study per protocol and is responsible for regulatory compliance with 21 CFR 50, 56, 312/812 and ICH-GCP. His other duties are IRB submissions and approvals, informed consent, participant safety and adverse event management, data accuracy, staff supervision and training, and accountability for study supplies. He stays available for FDA inspections and reports protocol deviations.